**"Queue or cron job?" versus "what's 17 × 24?"**

*Users ask our agent architecture questions and also trivial ones. With Anthropic's advisor prompts, which of these should go to the advisor?*

The architecture question should. For the advisor tool (beta on the Claude API, letting an executor model consult a stronger one), both the Claude Haiku 4.5 coding block and the Opus checkpoint block instruct the executor to call the advisor first on design, architecture, and risk questions where no file gets touched and the reply would be analysis or a recommendation with no other tool calls.

The multiplication is where the two texts differ. Only the Opus version adds an exemption: "(This does not apply to simple factual lookups or arithmetic; those you answer directly.)" The Haiku block contains no such sentence.